**Design note: storing saved-instruction data from the Compliance API**

This note covers a reporting table fed by the beta endpoint `GET /v1/compliance/organizations/{org_uuid}/user_preferences`, which exists only for Claude Enterprise organizations. It returns what an organization's current members saved as **Instructions for Claude** in claude.ai (`conversation_preferences`) and as **Global instructions** in Cowork (`cowork_global_instructions`).

**One row per user.** These settings belong to the account. Querying three Claude Enterprise organizations that share a member yields that member's same text three times, so the table keys instruction text on the user's `id` and collapses duplicates.

**Null means unknown.** The dashboard labels a `null` value or a missing member as "not available" and never as "no instructions". The endpoint withholds both values for certain members and presents them exactly like people who saved nothing: left out of the default list, and listed with two `null` values when `include_unset=true` is sent. This treatment continues even if the member writes new instructions later.

**Why the table cannot resolve the ambiguity from the response.** Withholding follows from account history. A domain claim asks people either to bring their personal account's data into an organization or to start fresh without it. Choosing to start fresh triggers withholding, and so does missing the deadline to answer. Starting a move of personal account data into an organization before September 1, 2026 (UTC) triggers it as well, with or without a domain claim, and an unfinished move counts. Any organization can be the subject of that claim or move, including one beyond our parent organization. The response carries nothing that marks a withheld member as different from an unset one.